**The file pane in SSH, WSL, and cloud sessions**

The file pane, the editor for files in Claude Desktop's Code tab, can edit most text files in SSH sessions on a Linux machine and in WSL sessions. That ability requires Claude Desktop v19.28495.1 or later. View-only cases include cloud sessions, SSH sessions on a macOS or Windows machine, and SSH or WSL sessions with a third-party provider. When the pane is view-only, ask Claude to edit the file.